Parallel tool use in the Messages API lets a developer run the tool calls contained in one Claude response at the same time. A tool call is Claude's request to use a tool the developer defined, which the developer's code executes before the result returns to Claude. The technique is taught in the Claude Academy course "Tool use with the Messages API", which assumes that basic tool use already works.